**We pinned our agent to Claude Fable 5 a while ago. Must we upgrade to 5.2 before it can chat while a long tool call runs?**

No upgrade is needed for that. The capability you describe is async tools in Claude Managed Agents, and three Fable versions support it: Claude Fable 5.2, Claude Fable 5.1, and Claude Fable 5. Each is listed on the Claude API, Claude Models on Google Cloud (Anthropic managed), and Claude Platform on AWS.

The feature is in beta, so send the beta header `managed-agents-2026-04-01`, and set `async_tools` to `{"type": "enabled"}` when you create the session. Check your client as well. It has to answer each tool call that waits on you, meaning a call that needs a confirmation or a result from your application, when that call's event arrives.